**Compaction fails with 401, 402, 403 or 400: what do I change?**

*Our LLM gateway logs show 4xx responses to the summary request when Claude Desktop on third-party (3P) tries to compact a long conversation. How do I read them?*

Compacting shortens a conversation by summarizing it, and the status on that summary request tells you the fix:

- **`401`, `402`, or `403`**: either the gateway credential expired or the gateway's quota for that user is spent. For an expired credential, have the user sign in again or issue a new key. For a spent quota, raise the quota.
- **`400` with your gateway's own error text**: the gateway itself rejected the summary request, for example on its own request-size or token limit. Raise or remove that limit for these requests.